**Questions about prompt injection and safeguards in Claude Code**

*What is prompt injection?*
It is the term for hostile instructions planted in a file, a web page or a tool result, written to steer Claude toward actions you never requested. A comment in a downloaded file that tells the assistant to run an unrelated command is an example.

*How does Claude Code defend against it?*
Its defenses include the permission system and trust verification. Auto mode has two more: a server-side probe scans tool results for suspicious content, and a classifier reviews actions.

*Where does auto mode fit?*
`auto` is one of six permission modes, alongside `default`, `acceptEdits`, `plan`, `dontAsk` and `bypassPermissions`. Whichever mode is active sets the baseline approval behavior for the session.

*Can I see what Claude intends to change before it starts?*
Yes, with the `plan` mode. There Claude investigates by reading, searching and running exploration commands, and then puts forward a plan that waits for your approval before the work begins. On an unfamiliar repository, this gives you a proposal to compare against what you actually asked for.

*Is sandboxing the same as the permission system?*
No. Sandboxing gives the Bash tool filesystem and network isolation enforced at the operating-system level. Permission rules are settings entries that allow, ask about or deny a tool call, and sandboxing is a layer apart from them. It applies to the Bash tool specifically.